A regulatory affairs associate at a small device company is partway through drafting a study plan with Claude when one stage stops and reports a failure. She wonders whether she must start again from the beginning.

She is using the clinical-trial-protocol skill from Anthropic's `anthropics/healthcare` GitHub repository, which builds a protocol in numbered steps. Each step is driven by a subskill, a separate instruction file, and a coordinating workflow called the orchestrator runs them. When a step fails or returns an error, the skill tells Claude to display the subskill's error message and then ask:

```
Retry step? (Yes/No)
```

Answering Yes re-runs that step. Answering No saves the current state and exits the orchestrator. Because the state is saved, she can leave, look into the problem and resume the workflow later.